**Familiar slash commands acting strangely in the app**

Ingrid moved from the terminal to the Code tab in Claude Desktop and types her usual commands from habit. `/config` brings up a settings window where she expected a terminal panel, and `/ide` answers:

```
isn't available in this environment
```

Nothing is broken. Built-in Claude Code commands that open an interactive panel in the terminal behave differently in the Code tab. `/config` opens **Settings > Code** or **Settings > Claude Code**, and some other commands, `/ide` among them, give the reply above.

When Ingrid needs to manage permission rules or configuration, she has two choices. She can edit the settings files directly; in local sessions, `~/.claude/settings.json` is shared between Desktop and the CLI. She can also run those commands from the standalone Claude Code CLI.